**Messages from other agents never show up in the chat panel**

Rosa builds an internal dashboard on the TypeScript Agent SDK. A subagent sends messages to her session, but her panel shows nothing until a turn finishes. These are peer messages: messages from an in-process teammate, a subagent, or another of her Claude Code sessions. By default, her app sees a peer message's `origin` only on the result of a turn that the peer message started.

To receive the messages themselves, she sets the `extraArgs` option to `{ "replay-user-messages": null }`:

```typescript
import { query } from "@anthropic-ai/claude-agent-sdk";

for await (const message of query({
  prompt: "Hello",
  options: { extraArgs: { "replay-user-messages": null } },
})) {
  console.log(message);
}
```

Peer messages then arrive on the stream as replayed user messages. Each one carries `origin`, and its text is in `message.content`.